**My understanding is that Claude Code can go from an issue to a pull request on GitLab as well as GitHub. Correct?**

That's correct. Anthropic's product page says that Claude Code, its coding product, works with GitHub, GitLab and your command line tools, and it presents this under the heading "Turn issues into PRs," where PR stands for pull request. Four steps are named: Claude Code reads issues, writes code, runs tests and opens pull requests. Anthropic presents this as a way to stop moving between separate tools on the path from a reported issue to a proposed code change.